**It's been quiet since we applied for Enterprise Frontier Safeguards from Claude Platform on AWS. I can just watch my inbox, right?**

Watch the Verification Portal too. Anthropic does email the decision on an Enterprise Frontier Safeguards (EFS, in beta) application, but on Claude Platform on AWS and Claude Models on Google Cloud (Anthropic managed) that email might not reach you. On those two platforms, you sign in to the portal from the Console, with **Open Verification Portal** on the Grants or Programs page. Review can take several weeks. If your company plans to accept the EFS terms, spend the wait preparing for the program requirements, since meeting them can take time.